**Questions and answers: the Zoom plugin's classic scope reference**

*Where is the reference, and what does it contain?*
It is the file `skills/oauth/references/classic-scopes.md` inside `partner-built/zoom-plugin`, in the GitHub repository anthropics/knowledge-work-plugins. Part of the Zoom plugin's OAuth skill, it credits developers.zoom.us/docs/integrations/oauth-scopes/ as its origin. Every entry names one of Zoom's classic OAuth scopes (permissions granted to an app), describes it briefly and lists its associated APIs. The entries for Zoom Contact Center include the `contact_center_*` scopes.

*What do the Contact Center scopes that end in `:master` do?*
They view data belonging to sub accounts. `contact_center_sms:master` views a sub account's SMS log information through List SMS logs. `contact_center_voice_call:master` views a sub account's voice call information through List voice call logs.

*Can one API be listed under more than one scope?*
Yes. List SMS logs is also the associated API of `contact_center_sms:read:admin`, whose description is "View all contact center SMS log information".

*Can one scope cover more than one kind of object?*
Yes. `contact_center_routing_profile:read:admin` gets and lists agent routing profiles as well as consumer routing profiles. Likewise, `contact_center_variable:read:admin` gets and lists both variables and variable groups, and `contact_center_variable:write:admin` creates, updates and deletes both.

*Are variable logs listed under the variable scopes?*
No, they are listed separately. Reading them, with List variable logs or Get a variable log, falls under `contact_center_variable_log:read:admin`. Delete a variable log is the only API under `contact_center_variable_log:write:admin`.